Lucía's agency builds on whichever cloud each client already pays for. She has containerized a Python Claude Agent SDK research agent using the Claude Cookbook's "Hosting your agent" example, and she is budgeting a week of rework for a client that uses neither Modal nor Kubernetes.

The rework is mostly unnecessary. The example's `hosting/Dockerfile` ports to Fly Machines, E2B, Daytona, Cloudflare Containers and Vercel Sandbox with only a different deploy command. Each provider exposes port 8000 and gives her a URL.

One step remains hers on every provider: mounting something at `/data` for persistence, since that is where sessions (saved conversations that can be resumed) are kept. She should also plan authentication, because the example's `server.py` enforces a bearer token only when the `AGENT_AUTH_TOKEN` environment variable is set.